**Connecting an SDK agent to an external service**

If Claude needs to work with an external service through structured tools, an agent built with the Claude Agent SDK should use MCP. CLAUDE.md covers project conventions and subagents cover delegated subtasks, but structured tool access to an outside system is the goal that maps to MCP. The place to configure it is the `mcpServers` parameter.